When a person reviews business rules in Claude Code's code-modernization plugin, the file of mined rules, `BUSINESS_RULES.md`, stays untouched. Verdicts are kept apart from it, in `analysis/$system/RULE_REVIEWS.json` and in `analysis/$system/RULE_REVIEWS.md` (`$system` being the system's name). A rule judged wrong therefore keeps its original card, and the verdict sits in the review files. The questions themselves appear in a pop-up. This is how the plugin's `modernize-review` command is defined to work.